An engineer runs Claude Code overnight on a long refactor with nobody watching. To survive API hiccups he set `CLAUDE_CODE_MAX_RETRIES` to 100, yet the job gave up far sooner than that.

Claude Code 2.1.186 (June 22, 2026) capped `CLAUDE_CODE_MAX_RETRIES` at 15, so a larger value on its own does not yield more retries. That release directed unattended sessions to a different environment variable, `CLAUDE_CODE_RETRY_WATCHDOG`.

Version 2.1.199 (July 2, 2026) then extended the watchdog variable. With it, the cap of 15 on `CLAUDE_CODE_MAX_RETRIES` is lifted, and the default retry count for non-capacity transient errors rises to 300.

For his overnight job, the engineer sets `CLAUDE_CODE_RETRY_WATCHDOG`. He runs `claude --version` first, because lifting the cap requires 2.1.199 or later.